**Q: We have two entities whose intercompany balances never agree at month-end, and I spend days chasing the gaps. Is there a Claude product that can take this on?**

Claude Cowork, which works with your files and connected systems, handles this job. It matches the balances across both entities' subledgers and sorts the differences into categories such as timing, rounding, and true breaks. It then drafts journal entries for the true breaks, each with a memo and a support reference. Claude Academy lists intercompany reconciliation as a Finance use case for Cowork that takes about 10 minutes. You supply the subledger exports and the FX rate sheet in a working folder, and Cowork writes the recon workbook and journal entry draft back to it.